A freelance web developer named Oskar is mid-task in Claude Code on Amazon Bedrock when a request comes back as "AWS authentication failed". He has just heard that his client's administrator disabled the model he was on, and he would rather not abandon the session.

The wording can mislead him. Claude Code displays a `403` response as "AWS authentication failed", so that is the message he sees when the rejection arrives as a `403`.

When a request fails because the model is unavailable, the fix is the `/model` command, which opens the model picker:

1. Run `/model`.
2. Highlight a model the account can use.
3. Press `s` to switch this session to it.

Oskar can then carry on in the same session with the model he chose.